**Q: I'm new to this API. To remove a workspace from a telemetry destination in the Claude API, what values do I need to supply, and where do they go?**

You need two IDs, and both are string path parameters, meaning they are written into the URL itself:

```
DELETE /v1/organizations/telemetry_destinations/{destination_id}/workspaces/{workspace_id}
```

- `destination_id` identifies the telemetry destination. It has the form `tdst_...`.
- `workspace_id` identifies the workspace you want off the list. It has the form `wrkspc_...`.

The prefixes help you avoid swapping them: the `tdst_` value follows `telemetry_destinations/`, and the `wrkspc_` value follows `workspaces/`. The workspace you name has to be on that destination's list, or the Remove a Telemetry Destination Workspace endpoint returns 404.